**Will my face or ID end up as training data for Claude?**

No. Anthropic does not use the identity data from Claude's identity verification to train its models. That data, such as your government-issued photo ID and any live selfie, is used solely to confirm who you are and to meet Anthropic's legal and safety obligations.

Collection is limited as well. Anthropic states that it is not collecting more than it needs and asks for the minimum information required to verify your identity.